**I've been reading `artifact_type_design_enabled` to see if Claude Design is on. Is that right? Also, where's the flag for the Data artifact type?**

It's the wrong flag for standalone Claude Design, which is reported by `claude_design_enabled`. `artifact_type_design_enabled` tells whether members can create artifacts of Anthropic's built-in Design type.

The Compliance API endpoint `GET /v1/compliance/organizations/{organization_id}/settings` has one flag per built-in artifact type:

- Data, such as dashboards: `artifact_type_dashboards_enabled`
- Design: `artifact_type_design_enabled`
- Docs: `artifact_type_docs_enabled`
- Motion: `artifact_type_motion_enabled`
- Sheets: `artifact_type_sheets_enabled`
- Slides: `artifact_type_slides_enabled`
- Whiteboard: `artifact_type_whiteboard_enabled`

Data is easy to miss because its flag name says "dashboards", while the admin setting is labeled "Data", under "Artifact types".